**`data_residency` in the Update Workspace response (Claude API)**

`data_residency` is the Workspace's data residency configuration. In the example response of the Claude API's Update Workspace endpoint it carries three fields:

```json
{
  "data_residency": {
    "allowed_inference_geos": "unrestricted",
    "default_inference_geo": "global",
    "workspace_geo": "us"
  }
}
```

`allowed_inference_geos` holds the permitted inference geos, with `"unrestricted"` allowing all of them, and `default_inference_geo` applies when requests omit the parameter. Those two are also request parameters. The third, `workspace_geo`, shows up in the response, but it is not listed among the `data_residency` parameters of the Update Workspace request.